If replies from a Claude model already begin after little or no thinking, one latency lever has nothing to offer them. If they begin with a long stretch of thinking, that same lever can bring the first visible output forward, with a possible loss of quality. The lever is the Claude API setting that turns off only up-front thinking, which some models accept at some effort levels and others reject.